**Q: Is there a command I have to type to make Claude use its PowerPoint or Excel skill?**

There isn't. With Code execution and file creation turned on, Claude decides from your request when one of Anthropic's built-in skills is needed and uses it automatically. Asking "Create a PowerPoint presentation about Q3 results," for example, causes Claude to use the PowerPoint skill, provided the capability is enabled.

Anthropic's built-in skills are available to all Claude users and include enhanced Excel spreadsheet creation and manipulation, professional Word document creation, PowerPoint presentation generation, and PDF creation and processing.